**Inference in your tenant, with some connections to Anthropic**

The standard installer's downloads, the Enterprise Admin Console, and optional features can still reach Anthropic after an administrator has turned off the desktop app's other connections to Anthropic-operated hosts. Public sector and highly regulated organizations need to account for that traffic separately from inference, which runs in their own cloud tenant and within the compliance boundary supplied by the provider and region. This describes Claude Desktop on third-party (3P), the mode with a configured inference provider, specifically when that provider is Amazon Bedrock or Google Cloud's Agent Platform.